New biology has two possible origins in the view of the Intuition Pumps skill, a part of Anthropic's bio-research plugin for life science researchers. A scientist may build a new tool, or may apply an existing tool in a clever way, and either route can yield novel findings. The skill records this among its seven key principles as Balance Logic and Technology.